Writing a business case for her board, a strategy analyst at a regional bank needs to name the benefit that other companies expect from AI agents. The 2026 State of AI Agents Report on claude.com asked what measurable outcomes organizations expected from AI agents over the next 12 months. The top five answers were:

- Increased efficiency or faster task completion: 44%
- Higher quality or accuracy of outputs: 37%
- Improved customer satisfaction or experience: 35%
- Improved employee productivity or capacity: 34%
- Cost savings or reduced operating expenses: 32%

Speed led, and the report calls efficiency gains the primary unlock from AI agents. It says speed improvements help organizations do more with existing resources. In her document, the analyst should present these numbers as respondents' expectations rather than results already achieved.